**I type text to Claude and get text back. Where do tokens come in, and when should I care?**

They come in between the two. The text you provide is a series of characters, and it gets encoded into a series of tokens, which is what the model processes. Tokens are a language model's smallest individual units, and each can correspond to a word, subword, character or even a byte. You haven't noticed them because they are typically hidden when you interact with a model at the text level. They become relevant once you examine the exact inputs and outputs of the model. If you need to know how many tokens a given text becomes on Claude, use token counting with the model you plan to use.